Per-field inheritance is the rule by which @Claude's settings pass between the org-level agent and agent scopes, the overlays bound to a Slack workspace or channel. Inheritance is not all-or-nothing. Along the channel → workspace → org chain, each field combines in its own way, according to the `config-guide` skill of Anthropic's claude-tag-troubleshoot plugin: custom instructions are concatenated, skills and plugins form a union, default GitHub repos, environment and model are first-non-empty, and memory is never inherited.